**Disconnect the workspace (Claude Tag)**

Disconnecting a Slack workspace from Claude Tag is done at `claude.ai/admin-settings/claude-tag`. Anthropic deletes the workspace's sessions and transcripts, memory, routines and artifacts, scopes (the workspace and channel units that carry settings), and members' account links. The app stays installed in Slack, so a workspace admin can pair it again. On Enterprise Grid, members' account links stay while another workspace in that Grid, or the Grid itself, is still connected to your Claude organization.